`platform.claude.com` hosts the trace of each Claude Managed Agents session at a URL assembled from two values, the workspace and the session ID. The workspace segment is `default` when the API key belongs to the Default workspace. A key from any other workspace needs that workspace's ID in the same position. In TypeScript, after `client.beta.sessions.create` has returned `session`:

```typescript
console.log(
  `Trace: https://platform.claude.com/workspaces/default/agents/sessions/${session.id}`,
);
```